**I've got my authorization code back from Zoom using PKCE. How do I turn it into tokens, and what does Zoom check?**

Send the code to the token endpoint together with the original `code_verifier`, the random secret your app generated before authorization. The PKCE guide in the Zoom plugin (anthropics/knowledge-work-plugins) shows the request this way:

```
POST /oauth/token
  code={CODE}
  code_verifier={ORIGINAL}
```

Supplying the verifier is how the app proves possession. Zoom stored the `code_challenge`, the hashed form, during the authorization step. Before it returns tokens, Zoom checks that SHA256(code_verifier) equals that stored `code_challenge`.